**Replacing a homemade queue with one submission**

To draft program notes for each concert of the season, an orchestra's ticketing team built its own thread pool and work queue in Java. The notes aren't urgent, and the queue needs constant fixing.

Claude's Message Batches API processes Messages API requests asynchronously at 50% of standard prices. In the Java SDK, a batch is created with nested builders: the outer `BatchCreateParams`, one `Request` per item with its own `customId`, and `Request.Params` for the model, token limit and message.

```java
import com.anthropic.models.messages.batches.BatchCreateParams;
import com.anthropic.models.messages.batches.MessageBatch;

MessageBatch batch = client.messages().batches().create(BatchCreateParams.builder()
    .addRequest(BatchCreateParams.Request.builder()
        .customId("request-1")
        .params(BatchCreateParams.Request.Params.builder()
            .model("claude-opus-5-6")
            .maxTokens(16000L)
            .addUserMessage("Draft program notes for an evening of string quartets")
            .build())
        .build())
    .build());

System.out.println(batch.id() + " " + batch.processingStatus());
```

The returned `MessageBatch` exposes `id()`, needed later to retrieve the batch and its results, and `processingStatus()`, which shows where processing stands.